**Q: I built a deck from a company template, and the validator in Anthropic's `pptx` skill lists schema errors that seem to come from the template itself. How do I filter those out?**

Pass the template with `--original`:

```
python scripts/office/validate.py deck.pptx [--original src.pptx]
```

In the anthropics/skills `pptx` skill, `validate.py` runs schema, relationship, content-type, chart and slide checks, and each failure names its fix. The `--original` flag baselines the schema checks against the template, so the template's own XSD errors aren't counted as yours. The skill says to pass it for any template-derived deck.

For decks generated with `pptxgenjs`, the skill tells Claude to run the validator after `writeFile()` and to fix the reported faults in the generator script rather than by hand-editing the packed XML.